In the Anthropic C# SDK, the major version number is the first of the three numbers in a package version, such as the 13 in 13.0.0. It selects the Claude API version for the application's requests. Whatever API version was current on the release of that major version is the one the SDK uses. As an example, `2026-10-21` came into use with version 13.0.0 of the `Anthropic` NuGet package. A developer who wants to know a project's API version should therefore start by checking the major version of the installed package.